How frequently do members run into their spending caps? A Claude Enterprise organization finds the answer by opening Organization settings > Usage and looking at the top of the page, under the heading "Blocked by a spend limit." The full view is designed for usage-based Enterprise plans. Where an organization has no usage-based seats, it is narrowed to current counts of members who are blocked or close to their limit.